An account manager starts Monday with clues about his clients scattered across chat messages, meeting transcripts and usage logs, and no clear idea of whom to call first. Ambral is built for that situation. It synthesizes signals from customer activity and interactions into AI-powered models of every account. From these, the system pinpoints who needs attention and why, autonomously drives or recommends expansions, and catches early signs of dissatisfaction to prevent churn, meaning the loss of customers. According to Anthropic's November 2025 article on Y Combinator startups, Jack Stettner was then Ambral's CTO and sole engineer. He relied heavily on Claude Code for development and on the Claude Agent SDK to power the product itself.